**I want a small Python helper that estimates what a Claude Managed Agents session will cost. What's the math?**

Add three terms: input tokens, output tokens, and runtime. Each token term is the count times the model's per-million rate, divided by 1,000,000. Runtime is hours in `running` status times $0.08 USD.

```python
def session_cost(inp, out, hours, in_rate, out_rate):
    return (inp * in_rate / 1_000_000
            + out * out_rate / 1_000_000
            + hours * 0.08)

# Claude Opus 5.6: $4 input, $20 output per million tokens
session_cost(50_000, 15_000, 1.0, 4, 20)
```

That call describes a 1-hour Claude Opus 5.6 session: $0.20 for input, $0.30 for output, and $0.08 for runtime, or $0.58 USD in total. The helper leaves out prompt caching, web searches, fast mode, and the 1.1x multiplier for `"us"` inference. Amazon Bedrock sessions are billed by AWS at other rates.